**Suppose Anthropic approves the application we submitted from our vendor's link. What do we actually get on the Claude requests that go through the vendor's product?**

Those requests can get two things. The first is a data retention exemption. Covered Models are the models that require data retention, and with the exemption they run under your vendor's Legacy zero data retention (Legacy ZDR). That arrangement belongs to the vendor, so the exemption applies only when the vendor has Legacy ZDR and has finished its own steps with Anthropic.

The second is Enterprise Frontier Safeguards (EFS), which is in beta. Your requests get EFS if the vendor supports it, so ask the vendor about its EFS support before counting on that benefit.